Wanting an agent to tidy the repository behind a city-transit timetable site, a developer takes the example agent from Anthropic's hosted guide on accessing GitHub. She asks the administrator of her self-hosted Claude Managed Agents server for "GitHub access," and the administrator asks exactly what to allow.

The answer has two parts, and they are separate permissions:

* **The Git host, allowed in the server's settings.** Working in a Git repository on a self-hosted server needs this.
* **`api.githubcopilot.com`, on the allowlist for MCP servers.** This list names the MCP server hosts that the server permits, and the guide's example agent needs this host on it.

Allowing the Git host alone isn't enough to run that example agent, so the developer's request names both entries.